A developer joins a project midway through and needs to know what is already tested before he changes anything. The team tracks its tests in Cucumber Studio, and he would rather ask an AI assistant than click through the platform himself. His question is what kind of information an assistant could actually pull from there.

The Cucumber Studio MCP server, a Model Context Protocol (MCP) server in the Claude plugin marketplace, answers that. Through it, AI assistants can retrieve four kinds of data from Cucumber Studio: test scenarios, action words, test runs and project information. For the new developer, that covers the written scenarios, the action words, the record of runs, and details about the project he has joined. The retrieval works through the server's integration with the Cucumber Studio API.